Which output limit belongs in the config file? A mobile developer is wiring up a Claude API agent that ports app screens to a new UI framework at high reasoning effort, and the number currently there was copied from an old chatbot project.

The setting is `max_tokens`, and the recommended value for agentic work is 64,000. The same figure is the published starting point at `xhigh` or `max` effort:

```json
{
  "max_tokens": 64000,
  "output_config": { "effort": "xhigh" }
}
```

One check comes first. If the target model's section of the Effort parameter documentation recommends a `max_tokens` value, that value replaces the 64,000. The effort level must also be one that the model accepts with the `thinking` setting in use. Responses this large should be streamed, and one ending with `stop_reason: "max_tokens"` counts as a failed attempt.